**Gone for good, yet something may be left**

An engineer about to remove a claude.ai chat, file, project document, or whole project by API should plan around two things. First, a successful removal can't be reversed, and no recovery window follows it. Second, related content is not always swept up. Deleting a classic project, for example, leaves its Cowork scheduled tasks in place. Both points apply to the delete endpoints of the Compliance API, which Claude Enterprise organizations can use.